Enterprise Frontier Safeguards (EFS) eligibility determines where an end customer's data goes when a platform serves Claude through Amazon Bedrock. For an end customer who is not eligible, the data is stored in Amazon's storage, and Amazon reviews the Safety Cases. Storage in a bucket held by the platform or the end customer is the arrangement for eligible end customers.